# How to Give an Existing Managed Agents Session a New MCP Server (Python)

Claude Managed Agents (beta, header `managed-agents-2026-04-01`) lets you change `agent.tools` and `agent.mcp_servers` on a session that already exists. No new agent version is needed. The change is local to that one session, and the underlying agent stays as it was. Permission policies and per-tool web settings such as domain filters can be changed the same way.

**Step 1: Get the session to `idle`.** Agent updates require the `idle` status, in which the agent is waiting for input. If the session is `running`, send a `user.interrupt` event by itself, then wait until the status becomes `idle`. An open workflow run, running or paused, still blocks the update with a 400 error.

**Step 2: Build the complete arrays.** Whatever array you send for `tools` or `mcp_servers` becomes the new value in full. To keep current entries, `GET` the session, edit the array, and `POST` it back.

**Step 3: Send the update.** This Python SDK call gives the session the agent toolset plus a Linear MCP server:

```python
client.beta.sessions.update(
    session.id,
    agent={
        "tools": [
            {"type": "agent_toolset_20260401"},
            {"type": "mcp_toolset", "mcp_server_name": "linear"},
        ],
        "mcp_servers": [
            {"type": "url", "name": "linear", "url": "https://mcp.linear.app/sse"}
        ],
    },
)
```

The server appears in two places. The `mcp_servers` entry gives it a `name` and a `url`, and the `mcp_toolset` entry in `tools` points to it with an `mcp_server_name` of the same value, `linear`.